Adding a credential as a Claude Tag channel manager has a side effect: Claude also allows the host that the credential uses. That is the single way a channel manager can affect the domains or rules of the channel's access bundle, the collection of credentials, domain entries, repository grants and plugins attached to the Slack channel. Any other change to the bundle's domains or rules is closed to them. Channel managers are non-Owner members who set up specific channels, and they're available on the Enterprise plan.